**When block boundaries and line breaks disagree in a Claude answer**

Newlines and block edges need not coincide in a cited extraction response from the Claude API. The pieces `"grass_color: "` and `"green"` belong to one line, while `"\nsky_color: "` starts another. To recover the lines, walk through the text blocks in their original order and keep adding text until a newline character marks a fresh line. Whenever a block supplies some text to a line, that line inherits the block's `citations`, so a block that spans two lines gives its citations to both. This step of rebuilding lines comes first, before any splitting into names and values.